A replacement project that stretches over months has an expiry to watch. In Claude Enterprise, an old MCP tunnel that shows the banner "This is a beta tunnel" must be kept working until it's replaced, and its server certificate lasts only 90 days. The check to make during that period is that certificate renewal runs, on Helm or on Docker Compose, depending on how the old install was deployed.